**Q: What changes in the protocol metadata once the clinical-trial-protocol skill finishes its operations file?**

After creating that file, Step 4 of the skill in Anthropic's anthropics/healthcare repository tells Claude to edit `waypoints/02_protocol_metadata.json`. Claude sets `step_4_status` to "completed" and adds sections 9, 10, 11 and 12 to the `sections_completed` array. It changes `protocol_status` to "sections_complete", with final concatenation still pending, and updates the notes. It also adds a `waypoint_files` object that tracks the protocol's section files, shown this way in the skill's example:

```json
"waypoint_files": {
  "foundation": "02_protocol_foundation.md",
  "intervention": "03_protocol_intervention.md",
  "operations": "04_protocol_operations.md"
}
```